Members of a debate club's practice app are assigned a topic and want a starter slide deck for it. The developer would like one small working call, on this week's topic of renewable energy, before wiring up the interface.

Anthropic's pre-built `pptx` Agent Skill covers PowerPoint output. An Agent Skill is a folder of instructions, scripts, and resources that runs in the code execution environment. With the Python SDK and claude-opus-5-6, the Messages API request is:

```python
client = anthropic.Anthropic()

response = client.messages.create(
    model="claude-opus-5-6",
    max_tokens=4096,
    container={
        "skills": [{"type": "anthropic", "skill_id": "pptx", "version": "latest"}]
    },
    messages=[
        {"role": "user", "content": "Create a presentation about renewable energy"}
    ],
    tools=[{"type": "code_execution_20250825", "name": "code_execution"}],
)
```

Here `container` selects the Skill, and `tools` supplies the code execution tool that Skills require. A created file is returned as a `file_id`, which the app downloads through the Files API.